Tutorial videos for a spreadsheet course need callouts on 1920×1080 frames. The developer guessed that a standard-resolution-tier Claude model scales the long side to 1,568 px, converted coordinates from 1568×882, and got visibly misplaced callouts.

Claude keeps the aspect ratio and takes the largest size that satisfies two limits together: maximum edge length and visual token budget. Here the result is 1456×819. This Python reference implementation computes it; pass `max_edge=2576` and `max_tokens=4784` for high-resolution-tier models.

```python
import math


def count_image_tokens(width: int, height: int) -> int:
    return math.ceil(width / 28) * math.ceil(height / 28)


def resized_size(
    width: int,
    height: int,
    max_edge: int = 1568,
    max_tokens: int = 1568,
) -> tuple[int, int]:
    def fits(w: int, h: int) -> bool:
        return (
            math.ceil(w / 28) * 28 <= max_edge
            and math.ceil(h / 28) * 28 <= max_edge
            and count_image_tokens(w, h) <= max_tokens
        )

    if fits(width, height):
        return (width, height)
    if height > width:
        resized_h, resized_w = resized_size(height, width, max_edge, max_tokens)
        return (resized_w, resized_h)

    aspect_ratio = width / height
    lo, hi = 1, width  # lo always fits; hi never fits
    while lo + 1 < hi:
        mid = (lo + hi) // 2
        if fits(mid, max(round(mid / aspect_ratio), 1)):
            lo = mid
        else:
            hi = mid
    return (lo, max(round(lo / aspect_ratio), 1))
```

Calling `resized_size(1920, 1080)` gives the dimensions to convert from.